**Q: Our failover drops from Claude Fable 5.1 to Claude Opus 5 and later returns. Should I strip thinking blocks first so the calls don't get rejected?**

Stripping isn't needed to avoid a rejection. As of 2026-09-03, switching models partway through a conversation does not fail a Claude API request. These cases all return 200:

- an upgrade
- a downgrade
- a round trip
- a downgrade combined with an edit

That holds whether `prefix_mismatch_behavior`, the setting for handling edited history, is `"error"` or `"drop_block"`.

Keeping the blocks also helps you. Claude Opus 5 cannot read Claude Fable 5.1's `thinking` blocks, so the API leaves them out of that call, but Claude Fable 5.1 reads every block again on return, provided your client kept the history intact.